Marisol, a desktop engineer at a transportation agency, has just pushed device policy to a test laptop and wants proof that it took effect before she tells her manager the rollout is ready. She can check this from Claude Desktop itself. On a device that is correctly managed for Claude for Government, the sign-in screen of Claude Desktop offers **Sign in with your organization**, and the claude.ai option is hidden. If she sees that screen, the first check has passed.

For a closer look, she opens the Help menu and runs the diagnostic report. That report shows the configuration that Claude Desktop loaded, so Marisol can compare what the app actually picked up with the values her management system was supposed to deliver.